**My theme has been sitting in `~/.claude.json` since an older Claude Code version. Is that value ignored now, or do I need to move it?**

It still takes effect, as a fallback. For both `theme` (the interface colors) and `terminalProgressBarEnabled` (the busy indicator on the terminal tab or taskbar), Claude Code honors a value that an older version left in `~/.claude.json`, provided no settings file sets that key.

As soon as the key appears in a user (`~/.claude/settings.json`), project (`.claude/settings.json`), local (`.claude/settings.local.json`), or managed settings file, the old value no longer applies. For example, this user settings content would take over from both legacy values:

```json
{
  "theme": "light",
  "terminalProgressBarEnabled": false
}
```